One agent serves every shop on an online marketplace's support desk. A single seller wants a custom tone for tonight's sale, and the developer worries that changing the instructions will alter answers for all the other shops.

Session overrides in Claude Managed Agents (beta) avoid that. An `agent_with_overrides` object applies only to the session being created, where a session is one agent instance within an environment. It does not modify the agent resource and does not create a new agent version, so other sessions referencing the same agent are unaffected. In Python:

```python
sale_session = client.beta.sessions.create(
    agent={
        "type": "agent_with_overrides",
        "id": agent.id,
        "system": "Answer shoppers in a playful tone.",
    },
    environment_id=environment.id,
)
regular_session = client.beta.sessions.create(
    agent=agent.id,
    environment_id=environment.id,
)
```

The second session uses the agent's latest version with its own system prompt, and nothing needs reverting after the sale.